**The organization-wide activity cap, per minute**

The per-minute cap in Claude Managed Agents (beta) bounds the combined activity of all sessions in an organization. A thread that meets it stops, and its own stream carries a `session.error` with a message naming a rate limit. Give it a minute before asking the agent to continue. Sessions with async tools are handled differently: there the server retries a tool call that meets the cap.